The `usage` object in a Claude API response carries five token counts, and each is priced at its own rate. They are uncached input, 5-minute cache writes at 1.25x the input price, 1-hour cache writes at 2x the input price, cache reads at the model's own cache-read price, and output. A task's cost is the sum over all of its requests. The Usage and Cost Analytics API reports the aggregate.